Using Claude only inside a vendor's product, with no Claude organization of its own, doesn't stop a company from starting an application for Enterprise Frontier Safeguards (EFS, in beta). The applicant opens the vendor's link, which leads to Anthropic's Verification Portal, and the first step depends on what exists. Where there is an organization, the applicant signs in to it. Where there isn't, the applicant creates one on the spot and picks **Company or organization**, since individual accounts can't apply.